**I'd like to hand Claude a brand-new tool definition partway through a chat, inside a message. Which platforms let me do that?**

Defining a tool inside a message is the beta `inline-tools-2026-09-15`. It is documented for four platforms: the Claude API, Claude Platform on AWS, Claude Models on Google Cloud (Anthropic managed), and Microsoft Foundry. Claude in Amazon Bedrock (`bedrock-mantle`) and Google Cloud Vertex AI are not among them, and note that Vertex AI is listed separately from the Anthropic-managed Google Cloud offering. The beta matters for preserved thinking, which checks that the conversation before a replayed `thinking` block is unedited, because it supplies an append-only form for a change that otherwise has none.